Dispatchers at a moving company want an inbox of everything the helper agents tell the lead agent: the truck-sizing helper's findings, the packing helper's question about a piano. The developer was about to instruct every helper to also write its messages to a shared file.

Claude Managed Agents (beta) already reports these messages. A multiagent session has a primary thread, read at `/v1/sessions/{session_id}/events/stream`. When a subagent sends the primary thread's agent a report or a question, that stream shows an `agent.thread_message_received` event. It includes `from_session_thread_id` (which thread sent it), `from_agent_name` (which agent) and `content` (the message). In the Java and PHP SDKs the name field is `fromAgentName`; in C# and Go it is `FromAgentName`.

The event name is relative to the stream. On a child's own stream, the same type marks a message arriving at the child, such as its delegated task.